**Look-alike activity names in the Claude Compliance API**

Several values for the `activity_types[]` filter of `GET /v1/compliance/activities` differ by only a word or two. This comparison sheet separates three groups.

**Artifact pins and defaults**

- `claude_artifact_organization_pin_updated`: an artifact was pinned so members see it first among the organization's shared artifacts, or the pin came off.
- `claude_artifact_type_pin_updated`: an artifact was pinned or unpinned for an artifact type, as when a design system is pinned into every member's picker.
- `claude_artifact_type_default_updated`: the organization's default artifact for a type, such as its default design system, was set or cleared, with no modification to either artifact named.

Pinning of either kind leaves access to the artifact as it was.

**Claude Approvals: settings or policy**

- `claude_code_approvals_org_settings_updated`: Claude Approvals went on or off across the whole Claude organization. A person as actor made the choice in organization settings. A `system_actor` means a repository's policy file switched it on, and an `anthropic_actor` means Anthropic staff switched it off; both are possible only when the organization had no saved value.
- `claude_code_approvals_org_policy_updated`: an admin changed, for one GitHub organization, whether its policy applies or which repository holds that policy.

**Keys for Claude Code self-hosted runner pools**

- `claude_code_runner_pool_secret_minted`: the registration key that runners present to join the pool.
- `claude_code_runner_pool_proxy_key_minted`: an agent proxy key, minted by an administrator, that a customer-run agent proxy exchanges for short-lived proxy tokens. Runners cannot be registered with it.

In both cases the record notes the minting and never holds the key.